After an acquisition, a furniture maker runs two linked Claude Enterprise (claude.ai) organizations. Its on-call tool logs staff out of Claude on all devices, and the developer expects the existing credential to cover employees of the acquired company.

It won't. An Enterprise Admin API key with `write:members` works only in the organization where it was created. Each linked organization needs its own key, created by that organization's primary owner. The tool must hold both keys and pick the one for the member's organization before calling the Claude Admin API's beta endpoint `POST /v1/organizations/users/{user_id}/sign_out`.

Create the keys before they are needed. Selecting `read:members` as well lets the same key look a member up by email address and get the `id` that the sign-out request takes.